Where did the menu blurbs go? A developer at a food truck directory awaited the call that submits 2,000 prompts to Claude in bulk, tried to save the return value as text, and found no blurbs in it.

With the Message Batches API, processing is asynchronous, so the TypeScript call `client.messages.batches.create()` resolves to a batch object instead of the model's replies. Two fields on that object matter right away:

```typescript
const messageBatch = await client.messages.batches.create({ requests });

console.log(`Batch ID: ${messageBatch.id}`);
console.log(`Status: ${messageBatch.processing_status}`);
```

Here `requests` is the array of entries, each with a `custom_id` and `params`. The `processing_status` field shows the batch's current state. The `id` is the thing to store, since `retrieve`, `results` and `cancel` on `client.messages.batches` each take it as their argument. The blurbs arrive through `results` once the status is `"ended"`.